**What counts as a "round" in MCP elicitation?**

A round has two halves: your remote MCP server returns an `input_required` result, and a later call answers it. Elicitation is how a server on Model Context Protocol specification version 2026-07-28 asks the person using Claude for input, by form or link, during a tool call.

Rounds and requests are counted separately, because a single `input_required` result can hold several requests. In a Claude chat conversation, keep to nine rounds in a tool call and four requests in a result. An `input_required` result with no `inputRequests` and no upload targets isn't a way to wait: Claude calls again at once, and each of those calls uses up a round.